A market research firm pays for a search service that it exposes as an MCP server. Amara, the administrator, put `WebSearch` in `disabledBuiltinTools` and told staff to ask for the firm's search tool by name. She would prefer ordinary web search to go through that service.

Claude Desktop v20.24353.0 (2027-01-05) added `replacesBuiltinTools.WebSearch` to `managedMcpServers` entries for third-party (3P) deployments. In the server's entry, Amara names one of its tools there, and web search then runs through that tool. The tool must take the search text as `query`, so she confirms that with the server's developer.

Her earlier workaround needs careful removal. She should take `WebSearch` out of `disabledBuiltinTools` only for devices that have this version, because older versions would search at the firm's provider.